**Can Managed Agents tell me what my orchestrator-and-workers run would have cost if everything had run on the frontier model?**

It can't. The Managed Agents beta API reports what a run actually cost, through `usage.list_cost` on the session and on each thread, but it has no figure for a counterfactual such as the same team workload at all-frontier rates.

You calculate that yourself. Take the frontier model's input, output and cache-read rates per million tokens (MTok) from the pricing page, apply them to each thread's token counts, and sum across all threads, orchestrator and workers alike. Limit the rate table to this what-if and use `usage.list_cost` for every real bill. The Claude Cookbook orchestrator-pattern notebook uses the calculation to isolate the effect of billing the reading at the worker rate.